To understand how her teammates tune Claude Code, an engineering manager asks them to note in a spreadsheet how hard Claude was set to work on each task. The notes are patchy, and nobody records the moments when a skill or subagent used a different setting.

A hook can capture this automatically. Hooks are commands that Claude Code runs at lifecycle events, with JSON on stdin. The `effort` field is an object whose `level` is the effort level setting when the hook runs: `"low"`, `"medium"`, `"high"`, `"xhigh"` or `"max"`. It reflects a skill's, a subagent's or an `ultrathink` level too. The environment variable `$CLAUDE_EFFORT` holds the same level:

```bash
echo "$CLAUDE_EFFORT" >> ~/effort.log
```

The field is present for `PreToolUse`, `PostToolUse`, `Stop`, `SubagentStop` and other events with a tool-use context, on models with effort. If the model doesn't support the chosen level, `level` shows the one that ran.